The Claude app for Slack, used with Claude Tag, reads and posts in two places only: channels it has been added to, and direct messages. Installing the app does not put it in any channel. To read the full history of a channel, Claude has to be added to that channel. One qualification applies: workspace search can surface content from public channels, just as it can for any Slack app that holds the search scope.